**Briefing: is the eval ready for a sweep?**

Anthropic's eval-audit-and-sweep skill, part of the "Picking the Right Model" Code with Claude workshop, works in two phases. Phase 1 audits an existing eval. Phase 2 sweeps it across models and inference parameters. Four harness checks from the Phase 1 checklist bear directly on whether the sweep can run and whether its numbers can be used.

**Settings must be reachable.** Claude locates where the model ID is set. If it is buried in the call site instead of passed in, the sweep needs a refactor first. The checklist wants `model` as a top-level argument to the eval's run entrypoint, ideally joined by temperature, reasoning/thinking settings and the output-token cap.

**The setup must be the one that ships.** An eval measuring something different from production is, in the checklist's words, "a very common failure mode": the eval says "fine" and production says otherwise. Claude is told to diff the two explicitly, covering system prompt, tool definitions, model version, temperature and any scaffolding.

**The harness must handle both extremes correctly.** A known-good model or oracle should score near 100%, and a random or null baseline should land near chance. A failing oracle means the harness or grader is broken. A random baseline that does not fail means the grader is too lenient.

**Noise must be smaller than the question.** One run yields a point estimate with no error bar, so the harness should support repeating the task set, commonly three or more times, and reporting the spread. Differences smaller than that spread are not meaningful. The checklist's rough heuristic is that a pass-rate difference should be several multiples of the run-to-run standard deviation before anyone acts on it. If the user cares about 2-point differences and the noise floor is 5 points, Claude says so before any sweep.